Deleting a line from the config seemed enough. A developer of a fitness-program builder removed the entry for the second-opinion model, pushed the update, and then saw `anthropic.advisor` threads appear in new sessions anyway.

In Claude Managed Agents (beta), the advisor is a model that the primary thread consults mid-turn. On an agent whose `multiagent` block already has the type `multiagent_20261001`, an update that omits `advisor` keeps the existing advisor. Removal has to be stated explicitly in the update:

```json
{"multiagent": {"type": "multiagent_20261001", "advisor": {"type": "disabled"}}}
```

Check the agent's type before sending this. An agent still on the older `coordinator` type must not receive that block, because changing type replaces the whole block: its `agents` list is dropped, and `subagents` and `workflows` take their defaults, which are on.